A value that establishes whose checkpoint you are holding must come from outside the API being checked. Checkpoints are the signed statements that commit to every entry in the Access Transparency transparency log (beta), and your organization UUID ties them to you. Skip the `organization_uuid` field on the Compliance API Activity Feed, even though it matches, and look the UUID up in the Claude Console (`platform.claude.com/settings/organization`, the Organization page). Prefixing it with `axt.anthropic.com/` gives the log's origin, `axt.anthropic.com/<organization UUID>`, which you derive locally and never read from a response.